**Which companies did Anthropic profile in its piece on Y Combinator startups using Claude Code?**

Three of them: HumanLayer, Ambral and Vulcan Technologies. Anthropic's article "How three YC startups built their companies with Claude Code," published November 17, 2025, took each from a different Y Combinator (YC) batch. HumanLayer came from F24, Ambral from W25 and Vulcan Technologies from S25. The article reported that HumanLayer built its entire platform with Claude Code, Anthropic's agentic coding tool. Ambral was scaling AI-powered account management with subagent-powered workflows, and Vulcan Technologies was using Claude Code to tackle regulatory complexity for the government and industry.